**Decision guide: which dataset operation to ask for in the Adaption plugin**

The Adaption plugin for Claude offers several ways to create or change a training dataset. The right one depends on what data already exists.

**No data exists yet.** Use Invent, the feature that generates a synthetic dataset from a natural language description. It requires no seed data, meaning no starting examples. A sample request is "Generate 1,000 customer service examples with Invent". The related tools are `generate_dataset` and `list_invent_domains`.

**Data exists outside Adaption.** Bring it in with `import_dataset`, then process it with `run_dataset_adaptation`.

**The dataset needs more rows.** Augmentation, through `augment_dataset`, adds synthetic rows. These can be domain rows or general rows.

**The rows must suit another language or country.** The plugin translates and localizes rows for other languages and countries, and it has a separate tool for each operation: `translate_dataset` and `localize_dataset`.

**The data is split across datasets.** `combine_datasets` joins datasets, provided they are compatible.

**The data is needed elsewhere.** Ask for export links.

Cost is the other factor in the choice. Adaptation, augmentation, translation, localization and generation all spend credits, as does training. Each tool that spends credits has an estimate mode, which lets Claude display the cost before anything launches. Someone weighing whether to augment an existing dataset or generate a new one with Invent can therefore ask for estimates before starting either job.